**Q: Minimum container size and bandwidth per resolution in Zoom Web SDKs?**

The HD Video Resolution guide in the partner-built Zoom plugin, part of Anthropic's knowledge-work-plugins repository, gives three thresholds. The container is the page element in which the video is rendered.

- **360p** needs a container of at least 480 × 270 and 600 kbps.
- **720p** needs 1280 × 720, or 720 × 411 in gallery view, and 1.2-1.5 Mbps.
- **1080p** needs 1920 × 1080 and 2.5-3.0 Mbps.

Resolution follows the rendered container size automatically. The guide states the consequence bluntly: "If your video container is smaller than 1280×720, you will NOT get 720p video - it will automatically scale down."